A marketing agency's client portal keeps a local copy of each agent session's settings and shows a spending meter. After one edit, most fields in the local copy went blank, because the code overwrote the whole record with the change notice.

In Claude Managed Agents, `session.updated` fires when a session update changed at least one field, and it carries only the changed fields. The portal should merge those fields into its record. Removing a budget is reported as `budget: null`, so the merge has to tell an explicit null (budget removed) from an absent field (unchanged).

The spending meter needs another event, `session.usage`, which is a snapshot of the session's cumulative usage and tracked list cost. Since the figures are cumulative, the meter shows the latest snapshot and does not add snapshots together.